**Q: I'm typing an enum for `role` on failed External Storage checks in the Claude API. What values should it hold?**

The `role` field of the beta `BetaExternalStorageFailedCheck` object has seven listed names and can also be `null`:

- `ingest`
- `maintenance`
- `media_erasure`
- `read`
- `transcripts`
- `transcripts_verify`
- `verify`

Each name identifies the part of your access grant that the failed verification check is about, and `null` means that the check is not about one. Make the field nullable, and have your parser accept strings outside this list, because new names may be added to it.